Dispatchers at a bike-courier company keep asking whether the routing fix has reached them. The developer's only method is to message a dispatcher and ask them to try it.

The Claude Enterprise Plugins API answers this directly. A successful upload shows that the version was stored, but members might still be served an older one, for example when the plugin is pinned to a chosen version. To check, read the plugin and compare its `served_version_id` with the `id` returned by the create-version request. In the Python SDK:

```python
client = anthropic.Anthropic()

uploaded_id = "pluginver_01Jd5sK2nQ8wE4rT6yU1iO3p"  # id from the upload response
plugin = client.organization.plugins.retrieve("plugin_01Hq3vX8kZcN2mB7pR4tY9wL")

print(plugin.served_version_id == uploaded_id)
```

`True` means dispatchers are served the new build. Reading the plugin requires an Enterprise Admin API key with the `read:plugins` scope.